**File-read activation of Agent Skills**

File-read activation is one of two patterns by which a model loads an Agent Skill on its own judgment. The model takes the `SKILL.md` path from the skill catalog, the list of available skills, and passes it to its standard file-read tool. The file's content comes back as a tool result. Because the agent's existing file-reading capability is sufficient, no special infrastructure is needed. When the model has file access, this is the simplest approach; the other pattern is a dedicated activation tool.